A research coordinator named Wei keeps grant drafts and reference files grouped together in claude.ai chat. When he heard that his Team organization was turning on a version where Claude starts threads for tasks, he began copying his material into a document in case it vanished.

He didn't need to. After a Team or Enterprise organization turns on Projects (public beta), members keep their classic projects, the earlier kind in claude.ai chat and Cowork that groups conversations and files but has no threads. If Wei wants the new kind, he can upgrade a classic project that he created, from that project's page. Some projects can't be upgraded, such as a shared project or an archived one.